For an end customer who uses your product, no field is mandatory when you create a Claude API user profile. Only a customer buying API access from you brings a requirement, which is `access_type` with the value `passthrough`. If you want to describe the customer further, `name` and `metadata` are available. So are seven more fields: `reference_id`, `entity_type`, `account_status`, `onboarded_at`, `country`, `email_hash` and `name_hash`. Those seven go inside `external_user_details`.